# Troubleshooting: approval cards in Claude for Outlook

An approval card is the prompt that Claude for Outlook shows before certain actions. The right response depends on which card appears.

**Claude asks before every mailbox search.**
Select "Always allow mailbox search" on the card, or turn on the switch with that name in Settings. The button and the switch are one control, and it applies to this device. It has a side effect: while it is on, Claude also reads the subject, sender, date, and a short preview of up to five emails that involve or mention one person. That person is the sender of the open message or, for a message you sent, its first recipient other than you. Turning the switch off ends these lookups and brings the prompts back.

**The switch is on, but a search still prompts.**
Check whether the search goes through a connector such as Microsoft 365. Connector searches follow that connector's approval, and the mailbox search switch does not cover them. Claude asks before each connector action unless you selected the connector's own button, for example "Always allow Microsoft 365 tools".

**The card says "This tool requires your approval each time it is used."**
This is expected. Some actions never offer an "Always allow" button, among them sending mail or Teams messages through the Microsoft 365 connector.

**The card says "Your organization requires approval each time this tool is used."**
On a direct connection to Anthropic, your Claude organization's admins have removed the button. They can do so for every connector, for one connector, or for some of a connector's tools. An "Always allow" choice that you made before for that connector does not stop the prompts.